Locating the point at which a prompt cache prefix stopped matching the previous turn became something the Claude API could report on May 13, 2026. The explanation arrived as `cache_miss_reason`. To receive it, a developer sent the `cache-diagnosis-2026-04-07` beta header and passed `diagnostics.previous_message_id` on the Messages request. This beta feature was released as cache diagnostics.